For a farmers' market vendor directory, a volunteer coder wants a terminal script that asks an agent something and prints the reply. Two things are unclear: whether to ask or listen first, and where the words are.

With Claude Managed Agents (beta, header `managed-agents-2026-04-01`), a Python SDK client opens the session's event stream first and sends the first `user.message` afterward:

```python
with client.beta.sessions.events.stream(session_id) as stream:
    client.beta.sessions.events.send(
        session_id,
        events=[{"type": "user.message",
                 "content": [{"type": "text", "text": "Draft Saturday's vendor notice."}]}],
    )
    for event in stream:
        match event.type:
            case "agent.message":
                for block in event.content:
                    if block.type == "text":
                        print(block.text)
```

The loop iterates over `stream` and dispatches on `event.type`. The agent's words come in `agent.message` events, whose `content` blocks of type `"text"` hold them in `block.text`. A full client adds cases for `session.status_idle` and `session.status_terminated` so that the loop ends.